**What got better in Claude Code's plugin browser in 2.1.326? I work in a small terminal pane and it was awkward.**

The `/plugin` interface in Claude Code 2.1.326 handles small panes better. The Discover and marketplace lists fit short windows, keeping the cursor and key hints on screen, and they respond to Home, End, PgUp, PgDn, the mouse wheel and clicks.

On the Installed tab, Home, End, PgUp, PgDn and clicks now work, and hidden rows are counted. In the Errors and Stats tabs, long errors no longer fill the screen and long skill names no longer break the table. Uninstalling a plugin from an error now asks first.